Claude for M365 in PowerPoint has directional risk bands based on slide count. Presentations under 100 slides work well. At 100 to 199 slides the risk is higher, and you should narrow your requests. At 200 slides or more, use is at your own risk. Larger files more often end a session with a step that never finished, and that risk rises steadily, so the bands are guides.